Amara's team routes Claude calls through a company gateway. After the Anthropic Python SDK went from `0.x` to v1, two things broke: a label sent twice with different capitalisation now arrives once, and a request signature raises an error.

Both come from v1's header rules. Header names are matched case-insensitively, so when two casings of one name appear across `default_headers` and `extra_headers`, the later replaces the earlier. This also covers `with_options(default_headers=...)`, the `ANTHROPIC_CUSTOM_HEADERS` environment variable and headers the SDK sets itself. Since Amara needs both values, she sends one comma-joined value. Header values must also be `str`, so `bytes` values need `.decode()`:

```python
client.messages.create(
    ...,
    extra_headers={
        "X-Team": "billing,reports",
        "X-Signature": signature_bytes.decode(),
    },
)
```

Passing `bytes` used to work despite violating the type annotations, and v1 raises an error for it.